**The `delete:compliance_user_data` scope**

`delete:compliance_user_data` is the scope that a Compliance Access Key needs in order to call Delete chat, Delete file, Delete project document, or Delete project in the Compliance API for Claude Enterprise organizations. It is granted when the key is created in claude.ai, separately from `read:compliance_user_data`, the scope that covers retrieval.